In Anthropic's marketing plugin, the `/seo-audit` skill looks for structured-data opportunities, meaning places where a site could add schema markup of types such as FAQ, HowTo, Product, Article, Organization and Breadcrumb. It also checks crawlability by reviewing the robots.txt configuration, whether an XML sitemap is present and accurate, canonical tags, and noindex/nofollow usage. Both items sit in the skill's technical SEO (search engine optimization) checklist.